**Q: New to the Python Agent SDK. Which message tells me how long a run took and what it cost, and which fields can I count on?**

That is `ResultMessage`, the final result dataclass in `claude-agent-sdk`, which carries cost and usage information. Six fields are always present: `subtype`, `duration_ms`, `duration_api_ms`, `is_error`, `num_turns` and `session_id`.

Everything else is optional and defaults to `None`: `stop_reason`, `total_cost_usd`, `usage`, `result`, `structured_output`, `model_usage`, `permission_denials`, `deferred_tool_use`, `errors`, `api_error_status`, `uuid`, `terminal_reason` and `origin`. Timing is therefore safe to read directly, while cost needs a check first:

```python
def summarize(message):  # message is a ResultMessage
    print(message.subtype, message.duration_ms, message.num_turns)
    if message.total_cost_usd is not None:
        print(message.total_cost_usd)
```